Claude is off in `#firmware-builds`, and a drone maker's developer still can't take the channel out of Claude's records. She suspects leftover add-ons, so she starts writing code to strip the plugins, skills and channel managers first.

That work won't help. In the Claude Tag API, in beta for Claude Enterprise organizations only, a channel's plugins, skills and channel managers don't stop a removal.

Her response is a `400` with no `error_code`. For a regular channel, that result means the channel has certain settings that an organization owner manages in claude.ai, such as a restricted runner pool. Nothing was removed, and the refusal holds for every organization, whether Claude is on or off. The fix is to ask an organization owner to remove the channel in claude.ai. A group direct message gives the same bare `400`, and that case should be skipped.